**Identifying which vault credential to retrieve in Terraform**

To fetch a stored credential with the Anthropic Terraform provider, a configuration has to say which vault holds it and which credential is wanted. The containing vault is identified by the String argument `vault_id`. The credential itself is picked out by its unique identifier, given in the String argument `credential_id`. Neither can be omitted, since these are the two required arguments of the provider's `anthropic_beta_vault_credential` data source. The provider is in public beta.

```
credential_id (String)  required
vault_id      (String)  required
```